### One error handler or two?

*Wiring up failure handling for programmatic tool calling. Will checking the HTTP status catch the common errors?*

Only one of the two. Programmatic tool calling lets Claude call your tools from code through the Claude API's code execution tool (`code_execution_20260120` or later), and its common errors arrive by separate routes.

An `invalid_request_error` on `tool_choice` is an HTTP 400 error response. It occurs when `tool_choice` names a tool whose `allowed_callers` doesn't include `"direct"`, and a status check sees it.

`invalid_tool_input` is found inside the response content. It is the value of `error_code` on a `code_execution_tool_result` error block, and it signals that the code execution tool was given invalid parameters. To detect it, go through the response's content blocks and inspect that field.